**We just finished onboarding to TRES Finance. I believe Organization Wallets is the report for confirming our addresses made it in, and Asset Balances is where the per-wallet balances live. Have I got that right?**

You have. Onboarding verification is one of four uses that the report catalog of the tres-report-advisor skill (TRES Finance plugin for Claude Code) lists for the Organization Wallets report, API type `INTERNAL_ACCOUNTS`. The other three are audit preparation, where it acts as evidence of monitored addresses, wallet registry review, and compliance documentation. The one related report that the catalog names for Organization Wallets is Asset Balances, which gives balances per wallet.